**Does Claude read the JSON error body to decide whether to show the Connect prompt? I want to get the wording right.**

The body's wording isn't what triggers it. On an MCP server using lazy authentication, which defers OAuth until a protected tool is called, the signal comes from the `401` status together with the `WWW-Authenticate` header. The JSON body is advisory only. Claude expects a refusal shaped like this:

```http
HTTP/1.1 401 Unauthorized
WWW-Authenticate: Bearer error="invalid_token", error_description="Authentication required for this tool", resource_metadata="https://example.com/.well-known/oauth-protected-resource/mcp", scope="orders:read"

{"error":"invalid_token","error_description":"Authentication required for this tool"}
```

Put your care into the status code and the header. In particular, `resource_metadata` is the URL Claude fetches to look up your authorization server, and the optional `scope` names the scopes to request.